A developer who has unstructured text and wants to turn it into a knowledge graph using Claude can find a tutorial for that job in Anthropic's claude-cookbooks GitHub repository. The material teaches how to construct such graphs with Claude handling the classical construction tasks. It is kept under the path `capabilities/knowledge_graph`, and its title is Knowledge Graph Construction with Claude.